Compaction (beta, header `compact-2026-09-04`) has the Claude API summarize older messages into a compaction block, but its response is silent about kept thinking, meaning the thinking blocks in turns that follow the block. Getting a summary back tells you nothing about whether those blocks still pass the prefix check on a model with preserved thinking, such as Claude Fable 5.1. The answer comes from the first request you send after swapping the block in for the summarized messages.